# Worked example: adding, revising and removing a tool by value

A support agent on the Claude API is several turns into a conversation when it needs an order lookup tool that the first request did not declare. It sends the beta header `inline-tools-2026-09-15` and appends this message:

```json
{
  "role": "system",
  "content": [{
    "type": "tool_addition",
    "tool": {
      "type": "tool_definition",
      "definition": {
        "name": "lookup_order",
        "description": "Find an order by its ID.",
        "input_schema": {
          "type": "object",
          "properties": {"order_id": {"type": "string"}}
        }
      }
    }
  }]
}
```

The object in `definition` is the complete entry that would otherwise sit in `tools`.

**A retry.** Suppose the agent cannot tell whether the addition went through and sends the definition again. An identical definition has no effect, so the repeat is harmless.

**A revision.** Later the lookup gains an `email` field. The agent appends another system message that defines `lookup_order` with the new schema. Since this definition differs, it takes over from that message onward.

**A limit on reuse.** A same-name definition may change the description or schema. Assigning the name `lookup_order` to a different type of tool would instead produce a 400.

**Caching.** To place a `cache_control` marker, the agent picks either the `tool_addition` block or the definition, because the marker may not appear in both. Had the definition been deferred with `defer_loading: true`, it could not carry the marker.

**Withdrawal.** When order lookups are finished, the agent appends one more `role: "system"` message, this time with a `tool_removal` block that refers to the tool by reference.